# Troubleshooting: List Federation Issuers in the Claude API

These entries cover `GET /v1/organizations/federation_issuers`, the beta organization endpoint that lists an organization's federation issuers. The reference call is:

```bash
curl https://api.anthropic.com/v1/organizations/federation_issuers \
    -H 'anthropic-version: 2026-10-21' \
    -H "Authorization: Bearer $ANTHROPIC_API_KEY"
```

## The call does not work with my Admin API key

The variable name `ANTHROPIC_API_KEY` in the command can suggest that a key belongs there, but this endpoint does not accept Admin API keys. The value after `Bearer` must be an OAuth access token scoped to `org:admin`. Run `ant auth login --scope org:admin` to get one, or obtain it through a workload identity federation rule. If you already use an OAuth token, confirm that `org:admin` is among its scopes.

## An issuer that was archived is missing from the list

This is the default behavior. The optional boolean `include_archived` is false unless you set it, and archived issuers are filtered out in that case. Add the parameter to see them:

```bash
curl "https://api.anthropic.com/v1/organizations/federation_issuers?include_archived=true" \
    -H 'anthropic-version: 2026-10-21' \
    -H "Authorization: Bearer $ANTHROPIC_API_KEY"
```

## I suspect that a required header is missing

Apart from the `Authorization` header that carries the token, the endpoint lists two headers, and both are optional. `anthropic-version` takes a string, shown as `2026-10-21` in the commands above. `anthropic-beta` takes an array of `AnthropicBeta` values. The reference call sends no `anthropic-beta` header at all, even though the endpoint is grouped with the beta organization operations, so check the type and scope of the credential before you add headers.